# Finding the Lesson: A Decision Guide for ELA Differentiation

The `k12-lesson-differentiation` skill, published in Anthropic's k12-teacher-skills GitHub repository, adapts an existing lesson into below-, at- and above-level versions. For English language arts (ELA), its reference file first asks Claude to work out where the original lesson is coming from. Four scenarios are possible.

**Was a lesson produced or discussed earlier in the conversation?** That is Scenario A. Claude is told to use that lesson directly and not to ask the teacher to share it a second time.

**Did the teacher upload a file?** That is Scenario B. Claude is to read the file before anything else and then confirm the grade level, the ELA strand (reading, writing, or combined), the standard, the learning objective and the lesson structure. It also identifies any text or texts the lesson uses. If the file cannot be read on the first attempt, Claude should state the error clearly and ask the teacher to re-share it.

**Did the teacher give a link?** That is Scenario B2. Claude is to fetch the URL, read its content and confirm the same details as for an upload. A failed fetch or unusable content calls for a clear error message and a request to paste the lesson text or upload the file.

In both B and B2 the instruction is identical: "Do NOT silently fabricate a lesson."

**Is there no lesson at all?** That is Scenario C, and Claude must ask before proceeding. The reference supplies the wording:

> "Happy to differentiate. Do you have a specific lesson in mind? You can paste it, share a file, or tell me the grade + strand (reading, writing, or both) + standard and I'll work from that."